`ahrefs-backlink-audit` is an Agent Skill included in the Ahrefs Skills - Automations.app plugin, which is listed in the Claude marketplace on claude.com. The skill audits Ahrefs backlinks and referring domains. It examines them on three points: relevance, recent changes, and source quality. Like the plugin's other skills, it is read-only.